**Free hours for the code execution tool**

Free hours are the monthly amount of sandbox execution time that an organization can use at no charge with the Claude API code execution tool: 1,550 hours per organization. They are relevant to requests that include neither `web_search_20260209` nor `web_fetch_20260209` (or later versions), since those are the requests billed by time. Beyond 1,550 hours, each further hour costs $0.05 USD per container.